The email-sequence skill of Anthropic's Marketing plugin, published in the knowledge-work-plugins GitHub repository, calls for one primary CTA, or call to action, in each email of a sequence. The primary CTA is specified by its button text and its destination. A secondary CTA is allowed only if it is appropriate for the stage that the sequence has reached.